**Q: We always protect private keys with a passphrase. I'm issuing the server certificate for our MCP tunnel in Claude Enterprise, so can I keep that habit? And which files do I end up with?**

You'll have to drop the passphrase for this key, because the server certificate's key on a Claude Enterprise MCP tunnel must have none. You provide two files, both PEM-encoded: `tls.crt` and `tls.key`. These rules, like the other server certificate requirements (issuer, validity, signature, key type, extensions and Subject Alternative Name), are relevant only if you're the one issuing the server certificate, which is your situation here.